**My Squarespace catalog is already set up, and I mostly need to look things up and make edits. Which tools in the Claude plugin deal with products I've already got?**

Three tools in the Squarespace plugin for Claude are for existing products: `squarespace_get_product`, `squarespace_query_products` and `squarespace_update_product`. As their names indicate, the first gets a product, the second queries products and the third updates a product. Adding something new is handled by a separate group made up of `squarespace_create_physical_product`, `squarespace_create_service_product` and `squarespace_create_gift_card_product`. The plugin's page in the Claude marketplace describes this side of it for sellers as the ability to "add and update products."